# Adding browser use to a Python app that already has custom tools

An application with its own tools can give Claude a browser too. Three changes are needed with the Anthropic Python SDK.

**Extend the request.** Put the toolset entry, which has no `name`, in `tools` and ask for something that involves webpages. Here `custom_tools` is your existing list of tool definitions:

```python
response = client.messages.create(
    model="claude-opus-5-6",
    max_tokens=2048,
    tools=[{"type": "browser_toolset_20260801"}, *custom_tools],
    messages=[
        {
            "role": "user",
            "content": "Open example.com/docs and tell me how to get started.",
        }
    ],
)
```

**Recognize browser calls.** When `stop_reason` is `tool_use`, browser blocks are those marked `"toolset_name": "browser"`. Their `name` gives the member tool (for instance `navigate`), and `input` contains that member's parameters only, so don't look for an `action` field.

**Route on two fields.** One of your tools might be called the same thing as a member. Deciding by the pair (`toolset_name`, `name`) keeps the two apart. The loop below filters on `toolset_name`, then passes `name` to `run_member`, your function that drives the browser and raises an exception on failure:

```python
results, failed = [], False
for block in response.content:
    if block.type != "tool_use" or block.toolset_name != "browser":
        continue  # route calls to your custom tools here
    result = {
        "type": "tool_result",
        "tool_use_id": block.id,
        "toolset_name": "browser",
    }
    if failed:
        result["content"] = "Not executed: an earlier action in this turn failed."
        result["is_error"] = True
    else:
        try:
            result["content"] = run_member(block.name, block.input)
        except Exception as err:
            result["content"] = f"Error: {err}"
            result["is_error"] = True
            failed = True
    results.append(result)
```

Replace the bare `continue` with handling for your own tools, since their calls need answers as well. The `failed` flag ensures that after one exception, the remaining browser blocks get the "Not executed" error instead of running.